An IT lead at a school district wants to grant access by Slack channel because it looks simpler. She assumes that tokens addressed to her gateway can come only from her own organization.

That assumption is wrong for the Claude Tag Custom Gateway sample (GitHub repository anthropics/claude-tag-wif-gateway-sample). The audience check, which confirms that a token carries the gateway's registered audience, is not a cross-organization barrier, because tokens minted for another organization can carry her gateway's audience.

The barrier is the subject check: a pin on her own organization in the token's `sub` claim, through an exact pin or an `organization_principals` entry. The optional channel-based mapping, `channel_principals`, does not check the agent's organization and bypasses that barrier. The sample deliberately accepts this known limitation, so she should prefer subject pins.